# Operations briefing: what a Claude Desktop update can do to SSH remote sessions

An update to Claude Desktop affects the Claude Code engines that SSH remote sessions run on a host, both idle ones and those cut off mid-turn. A turn is Claude's work until it finishes responding.

**Idle engines.** If the update includes a new remote server, Claude Desktop replaces the host's copy at a connection afterward, which ends idle engines. In version 19.28495.1 or later, a session with a `/loop`, a background task, or a scheduled job makes the app defer the replacement for up to 30 days, so that host gets a remote server fix later.

Otherwise an idle engine remains, with any credential Claude Desktop passed, until another event ends it: archiving, deleting or automatic deletion of the session (each with Claude Desktop connected to the host), Claude Desktop starting a fresh engine or ending it after some configuration changes, a host restart, the no-connection time limit, or someone ending the process.

**Interrupted turns.** A launch after an update, like one after a crash, is not a launch after an ordinary quit by the user. On a Linux host, Claude Desktop 6.6395.0 or later can then continue a turn with nobody opening the session. Among other conditions, the app must confirm that the old engine ended and find nothing it started still running, the host's launcher must not have started the session, the turn must have first stopped under 24 hours ago, and it must have been continued fewer than three times.

**Risk to plan for.** In a continued turn, Claude can start a cut-off command again. A migration or a delete may be half done, or still running where Claude Desktop can't see it.